**Q: mcpdo: which command wipes saved OAuth?**

Run `mcpdo auth/clear`. In the MCP Inspector's `mcpdo` tool, that command clears stored OAuth state.

```bash
mcpdo auth/clear
```

To look before clearing, `mcpdo auth/show <url>` prints the decoded access-token claims for a server, never the token. The Inspector's other surfaces have their own controls: **Clear OAuth** in the web client, the **Auth** tab (key `a`) in the TUI, and `--relogin` in the CLI, which revokes and discards the stored auth and then starts the login over.